A developer building a recipe-planning assistant wants the agent to recall household tastes across weeks while its tools run on her own hardware. Before committing, she has to tell her team how mature this capability is and which header belongs to it.

The fit is memory stores in self-hosted sandboxes, part of Claude Managed Agents. A memory store keeps the lasting copy of an agent's memories, and a self-hosted sandbox is one that runs on the developer's own host. The feature's status is beta, its supported platform is the Claude API, and its beta header is:

```
managed-agents-2026-04-01
```

Supported models include `claude-opus-5-6`, `claude-sonnet-5-6` and `claude-haiku-5-5`, among others. She attaches the household's store by listing it in `resources` when she creates the session, and her own worker downloads it and syncs changes back.